Two lawyers at a cosmetics company have opposite problems in the same week. One thinks a rival copied the company's brand name. The other fears that a new company product sits too close to someone else's. They wonder whether one tool serves both.

The `infringement-triage` skill in the ip-legal plugin of Anthropic's claude-for-legal repository covers both directions. Its intake asks about posture: whether the user is the potentially senior party (someone is taking theirs) or the potentially accused party (they are the ones being looked at). According to the skill, "The factors are symmetric but the output differs."

The first lawyer's "mine's being copied" triage routes toward an assertion letter. The second lawyer's "we might be exposed" triage routes toward a risk memo. In both cases the output flags factors for attorney review and does not find infringement or non-infringement.